In a retry's response, `fallback_credit` sits inside `usage` and holds a `status` object whose `type` gives the result. It belongs to fallback credit, the Claude Messages API beta in which a refusal returns a token that lowers the price of retrying on another model. Success reads as follows:

```json
"fallback_credit": { "status": { "type": "redeemed" } }
```

Read it on the retry that carried `fallback_credit_token`, since that is the request on which the credit is applied.